**`toolRunner` in the Anthropic TypeScript SDK can be awaited**

`client.beta.messages.toolRunner(...)` creates a tool runner, the beta helper that runs the tools Claude calls and manages the loop. The returned object is itself awaitable, and awaiting it gives Claude's final message. The variables `getWeatherTool` and `calculateSumTool` below stand for tools defined earlier with the SDK's helpers.

```typescript
const client = new Anthropic();
const runner = client.beta.messages.toolRunner({
  model: "claude-opus-5-6",
  max_tokens: 1024,
  tools: [getWeatherTool, calculateSumTool],
  messages: [{ role: "user", content: "What's 15 + 27?" }]
});

const finalMessage = await runner;
```